Property managers using a PHP maintenance-triage tool want a log line for every call the agent makes to the model: when it started, when it finished, and how many tokens it used. So far the developer timestamps only the tenant's request and the final reply, which hides the calls in between.

Claude Managed Agents (beta) marks each model inference call with a pair of session events. `span.model_request_start` says that a call has started, and `span.model_request_end` says that it has completed. The token counts come with the second event, so the log line is written there.

The field holding the counts is `model_usage`, which the PHP SDK exposes as `modelUsage`. Java uses `modelUsage` too, while C# and Go use `ModelUsage`.